The **Sessions** entry in the console sidebar of a self-hosted Claude Managed Agents server leads to sessions other than the one you just started, including those an application began through the API. Select the entry, then select the session. Your role limits what's there: administrators see every session, while people with the `developer` or `user` role see only those created under their own sign-in.